The condense_part prompt of Anthropic's Clinical Trial Forecast skill closes with format rules for a condensed report part. Claude keeps the original heading and the heading levels, keeps bracket citations, and leaves any figure line it retains exactly as it is. Figure lines have this shape:

```
![…](figures/…)
```

The response consists of `section_markdown` only.